"No invoice summary found" appears now and then in a freelancer billing app, right after the Claude agent finishes. Refreshing the page a moment later shows the summary.

This is a timing effect in Claude Managed Agents. Once a session (one run of an agent) goes idle, its output files can take a few seconds to be listed. A missing file at that moment calls for another attempt, not an error message. In the Anthropic Go SDK, repeat the beta session-scoped listing; the attempt count, pause and filename below are the app's own choices:

```go
found := false
for attempt := 0; attempt < 5 && !found; attempt++ {
    if attempt > 0 {
        time.Sleep(2 * time.Second)
    }
    files := client.Beta.Files.ListAutoPaging(ctx, anthropic.BetaFileListParams{
        ScopeID: anthropic.String(session.ID),
        Betas:   []anthropic.AnthropicBeta{anthropic.AnthropicBetaManagedAgents2026_04_01},
    })
    for files.Next() {
        if files.Current().Filename == "summary.csv" {
            found = true
        }
    }
    if err := files.Err(); err != nil {
        panic(err)
    }
}
```

The app reports failure only if `found` is still false afterwards.